A configuration file that refers to a Claude Enterprise custom role by name can stop matching later. If Anthropic provisioned the role, Anthropic might rename it, and the name that the Admin API gives in `display_name` may already be different from what claude.ai displays. The file should hold an identifier of the form `rbac_role_01CdEfGhIjKlMnOpQrStUv` instead, taken from the role's `id` field.